**The assess command in the code-modernization plugin**

Anthropic's code-modernization plugin for Claude Code includes a command, `/code-modernization:modernize-assess`, that answers the question "What am I dealing with?" for a legacy codebase. It produces an inventory, complexity measurements, technical debt and security findings, and a recommended modernization pattern. It accepts two argument shapes:

```
/code-modernization:modernize-assess <system> [--show-secrets]
/code-modernization:modernize-assess --portfolio <parent-dir>
```

The opening argument selects the mode. When the arguments start with `--portfolio`, the command runs Portfolio mode on the directory that follows. In every other case it runs Single-system mode and takes the first token as the system name, which the command refers to as `$system`. This parsing rule explains why flags belong after the name, as in `<system> --show-secrets`: a flag placed first would be read as the name of the system.

The two modes serve different readers. Portfolio mode sweeps every immediate subdirectory of the parent directory and builds a heat-map that a steering committee can use to sequence a multi-year modernization program. Single-system mode examines one system so that a VP of Engineering could carry a fact-grounded brief into a budget meeting.

The command looks for the code at `legacy/$system`, which is often a symlink to where the code really lives. Before starting, Claude is told to state in one line where that path points, using `readlink legacy/$system`. If the path does not exist, the command stops and says so, because nothing can run without the code. The remedy is the plugin's `modernize` command with a source path:

```
/code-modernization:modernize $system --source <path to the code>
```